A recruiting-software team has moved every client onto its own credential and now wants to stop its central account from charging clients directly. The lead asks where the switch is and whether it can be undone.

Under Linked billing, a beta Claude Platform OAuth feature, the behavior to stop is operator-only authentication: the default in which the operator service account bills a linked customer without that customer's OAuth access token. In the Claude Console, open the app's **Client authentication** tab. Under the operator service account, turn on **Disable operator-only tokenless authentication**, then confirm in the dialog box. In the API the setting is named `disable_operator_only_auth`.

The change is reversible, because turning that same setting off restores the default. Before turning it on, the team should confirm that it stores a refresh token for each linked client and that requests with their access tokens succeed.